Scraping session metrics from Claude Code self-hosted runners on Kubernetes takes port `9464`, and health checks from monitoring take port `8080`. Under the runner egress rule for the self-hosted Agent Proxy, a public beta, both are allowed through the `ingress` list of the NetworkPolicy named `claude-runner-egress`. With metrics added, that list looks like this:

```yaml
  ingress:
    - from:
        - namespaceSelector:
            matchLabels:
              kubernetes.io/metadata.name: <monitoring-namespace>
      ports:
        - port: 8080
          protocol: TCP
        - port: 9464
          protocol: TCP
```

The placeholder stands for the namespace where your monitoring runs. A cluster in which no monitoring reads the health port can drop `ingress` from the policy altogether.